**Doesn't a BAA with Anthropic mean an organization that handles PHI can get Enterprise Frontier Safeguards?**

No, that belief is mistaken. On Claude Platform, accepting the terms opens Enterprise Frontier Safeguards (EFS) only to organizations that do not process protected health information (PHI). Holding a Business Associate Agreement (BAA) with Anthropic leaves that rule as it is.

A BAA also narrows your platform options. If you have one, EFS is not currently available on Amazon Bedrock or on Claude Models on Google Cloud (Google managed). For context, EFS is the feature that keeps safety data in a bucket held by your company or your customer, and offering it to the customers you serve Claude to is in beta.